**`scripts/CLAUDE.md` on adding a reference dataset**

`scripts/CLAUDE.md`, in the fraud-detection skill of Anthropic's anthropics/healthcare repository, gives two rules for a new reference dataset. If its file has a clean header, it needs only:

```
ingest:{table, glob}
```

If it is messy, the document prefers a `preprocess` step that emits a clean CSV over piling on more `read_csv` options. Its reasons are that the resulting CSV is greppable and the ingest stays uniform.